**My agent's code calls the Claude API with a perfectly good key and gets 403s. What's going on?**

I'm new to Claude Managed Agents. The key is valid, but some calls fail when my code runs in the agent's cloud sandbox.

**Answer:** Check whether the environment uses `limited` networking. In Claude Managed Agents (beta, header `managed-agents-2026-04-01`), certain Claude API calls made by code inside a `limited` cloud sandbox fail with a 400, 403 or 404 status. A valid key does not prevent the 400 and 403 restriction errors. Read the message: wording such as `Requests sent from a sandbox with restricted network access are not allowed to use this endpoint.` marks one of them. For those 400 and 403 errors, move the failing calls out of the sandbox.